Files named `traces/<id>.json` supply transcripts to the built-in hillclimb adapter in the Claude API skill's eval report tooling. The adapter reads each file directly as a `Turn[]` list, an array of transcript entries as defined by state schema v2. A tool call and its result therefore occupy separate entries with these shapes:

```
{role: "tool_call", name, content}
{role: "tool_result", content}
```

Whoever writes the trace gives every call and every result an entry of its own.